Closing the chat window while waiting on Claude support does not cause an answer to be lost. A copy of each reply goes to an inbox as well, specifically the email address of whichever Claude account the user was signed in with on starting the conversation. The user can answer straight from that email and the exchange carries on, because chat in the support messenger and email are two views of one conversation.